**A wedding-speech generator with no server behind it**

To keep hosting simple, a solo developer wants his wedding-speech generator to be a static site, with the page itself calling Claude and the API key bundled into the JavaScript.

The Anthropic TypeScript SDK disables web browsers by default to avoid exposing API credentials. One client option enables them:

```typescript
const client = new Anthropic({
  dangerouslyAllowBrowser: true
});
```

The option does nothing to hide the key. Any visitor who opens the page can copy the credential from its code and use it for anything that credential allows. The Claude API call belongs on his own back end, with the page talking to that back end. Supported runtimes include Node.js 20 LTS or later (non-EOL versions), Cloudflare Workers and Vercel Edge Runtime. The advice holds even for an internal tool. Some organization and workspace settings, such as zero data retention (ZDR), also block browser requests with a 401 error.